Which network policy profile a session receives in the openshell-policy quickstart (anthropics/claude-quickstarts) depends on its environment, never on session or agent metadata. That puts the choice in the hands of the person creating the session, which is why `agentpolicy.yaml` should name the admitted agents in `profiles.<name>.agents`. Every kind of agent gets a separate self-hosted environment, and no worker starts for one left unmapped. The operator makes the mapping on the sandbox host:

```sh
agentpolicy environment set <env_id> <name>
```